**Giving analytics admins access to smart reports**

Admins with analytics access in a Claude Enterprise organization can't use smart reports until an Owner or Primary Owner enables the feature, because it starts off disabled. The steps are to open Organization settings > Capabilities, look for Analytics, and switch on the toggle labeled "Smart reports." The feature isn't usable with customer-managed encryption keys, a HIPAA configuration, or a hybrid deployment running inference on the organization's own cloud provider.